`serverService` and `serverEgressService` sit in the `gateway` block under `egress` in `cma-values.yaml`, and they name the server's two Services when self-hosted Claude Managed Agents sandboxes on Kubernetes use the egress gateway. Get the names from `kubectl -n cma-server get svc`; a new install reports `cma-server` and `cma-server-egress`. Change `egress.mode` to `gateway` in the same edit, and keep the file's other `egress` values:

```yaml
egress:
  mode: gateway
  gateway:
    serviceIP: 34.118.224.53   # the address that you chose
    serverService: cma-server
    serverEgressService: cma-server-egress
    apiServerCIDRs:
      - 203.0.113.10/32        # the cluster's API endpoint
```